A platform engineer at a logistics firm, Tomás, is drafting a new agent and needs to know which kinds of tools he can attach before he writes any configuration.

The agent will be an `anthropic_beta_bedrock_agent`, the resource in Anthropic's public beta Terraform provider that represents a Managed Agents agent on Amazon Bedrock. Each entry in its `tools` list has four attribute blocks, all optional: `agent_toolset_20260401`, `custom`, `mcp_toolset` and `memory_toolset_20261030`. Two of the names end in a number that is part of the identifier and must be typed exactly. Tomás starts with the agent toolset alone:

```terraform
resource "anthropic_beta_bedrock_agent" "example_beta_bedrock_agent" {
  execution_identity = {
    aws_role = { role_arn = "arn:aws:iam::111122223333:role/ExampleAgentRole" }
  }
  model = { id = "us.anthropic.claude-sonnet-5-5" }
  name  = "My First Agent"
  tools = [{ agent_toolset_20260401 = {} }]
}
```